**Q: How does an MCP client get told when something happens upstream? Is polling the only way?**

Polling is one of three ways. The Events extension of the Model Context Protocol (MCP), identifier `io.modelcontextprotocol/events`, lets a client subscribe to upstream events and receive them by poll, push or webhook.

Not every client offers all three delivery modes. In the community-maintained MCP Extension Support Matrix, an Events entry that names modes means the client supports only those, while a check means all three. Most of the listed implementations predate SEP-3415 reaching Final and track the draft specification. Events is also opt-in: the client uses it only when both client and server declare support in the `extensions` field of their capabilities.